**Why Claude got an error while a tool handler was still working**

In a TypeScript Agent SDK application, Claude can receive an immediate error result for a tool call whose handler hasn't returned yet. One cause is that the in-process MCP server owning the tool, built with `createSdkMcpServer()`, was disabled during the call. Every call to that server still in progress fails at that moment, each with its own error result. This behavior needs Claude Code v2.1.286 or later and comes from disabling the server with the `Query` method `toggleMcpServer()`.